Knowing what the Messages API lacks on `bedrock-mantle` (web search or the Files API, for example) does not tell you what an agent product on Amazon Bedrock lacks. That unsupported-features list applies to `bedrock-mantle` alone. The agent offering uses a different endpoint, needs a separate client and setup, and has its own permission policy defaults. It is Claude Managed Agents, and its gaps on Amazon Bedrock need their own check.